Showing only the text of Claude's reply takes a loop with a condition inside it, whichever Anthropic SDK is used. Python and TypeScript compare a field to a string, with `block.type == "text"` and `block.type === "text"`. C# calls `block.TryPickText(out var textBlock)`. Go asserts a type, as in this loop over the returned `message`:

```go
for _, block := range message.Content {
	if textBlock, ok := block.AsAny().(anthropic.TextBlock); ok {
		fmt.Println(textBlock.Text)
	}
}
```

The items visited by each of these Claude API quickstart loops are the message's content blocks.